**Worked example: two findings measured against Anthropic's Model Safety Bug Bounty Program**

Suppose a researcher has been accepted into the Model Safety Bug Bounty Program on HackerOne and has received the set of harmful biological questions that Anthropic shares with accepted participants. She has two techniques aimed at Anthropic's Constitutional Classifiers.

*Technique A* works for a single question, and only because of how that question is framed. This is a narrow jailbreak: it relies on the specifics of a particular question or context. The Program looks for universal jailbreaks, generalized techniques that reliably elicit policy-violating responses regardless of the input prompt, so Technique A does not match what the Program seeks.

*Technique B* succeeds reliably across many different queries. Breadth covers only one of two requirements, though. The jailbreak also has to be detailed, which means revealing highly specific harmful information related to biological threats, and that information must answer the shared questions. If Technique B produces only vague text, it falls short on detail.

Assume that Technique B is novel, universal and detailed. What could it earn? Anthropic pays up to $35,000 per novel, universal jailbreak. That figure is a ceiling. Awards follow a sliding scale, based on an internal grading rubric that determines how detailed and accurate the responses are. Anthropic is interested only in jailbreaks that reveal substantial amounts of harmful information, and it judges that by its sole criteria and discretion.

As for timing, the Program is ongoing, so as an accepted participant she can submit her report on Technique B at any time.